`expiresInSeconds` and `expiresAt` work as a pair for temporary uploads to the Claude Files API in the Anthropic PHP SDK (0.43.0 or later, no beta header). The first is passed to `$client->files->upload()` to set a lifetime, and the second is read from the returned file to see when it expires. The nullsafe operator `?->` covers files that have no expiry.

```php
use Anthropic\Core\FileParam;

$temporary = $client->files->upload(
    file: FileParam::fromString($content, 'report.txt', contentType: 'text/plain'),
    expiresInSeconds: 86400,
);
echo $temporary->expiresAt?->format(DATE_ATOM), "\n";
```